**Q: We turned Claude Tag off a while back, so I assume its retention policy is paused and the old sessions stay put. Right?**

That assumption is wrong. The retention period keeps applying even while Claude Tag is off. You can read it from the Claude Compliance API with `GET /v1/compliance/organizations/{organization_id}/settings`: the integer setting `claude_in_slack_session_retention_days` is the number of days without activity after which Claude Tag sessions can be deleted. In the admin settings it appears as "Retention policy" for Claude Tag.

Two caveats matter when you interpret it. The number is not an exact deletion date, because some sessions are kept longer. And the `value` is null while the retention setting itself is off, which is a different thing from Claude Tag being off.